**Q: Our help desk keeps walking people through pressing Connect on the remote MCP servers we push to Claude Desktop. Can that step go away?**

It can, on Claude Desktop v20.10192.0 (2026-12-29) and later. In that release, remote entries of the `managedMcpServers` managed configuration key gained two options so that users don't have to press Connect:

- `oauth.autoConnect`, which is for Windows.
- `oauth.enterpriseManaged`, which uses your organization's identity provider.

Both options belong to remote entries of `managedMcpServers`. They come with a catch: an entry that lacks what these options need isn't loaded. Make sure an entry has everything the option requires before you add `oauth.autoConnect` or `oauth.enterpriseManaged` to it.